Kwame's team has put its own gateway in front of Amazon Bedrock and pointed Claude Desktop on third-party (3P) at it. He'd like to remove the direct AWS hostnames from the firewall and needs to know which ones the app still calls.

With Amazon Bedrock as the provider, two hosts are in question:

- `bedrock-runtime.<region>.amazonaws.com` handles model inference. If `inferenceBedrockBaseUrl` is set, that URL's host replaces it.
- `bedrock.<region>.amazonaws.com` is the control plane, used for model discovery. In Claude Desktop 19.28495.1 or later, your own gateway's host in `inferenceBedrockBaseUrl` replaces this one too, unless devices use an Amazon Bedrock API key.

Kwame allows the gateway's host for inference. Before dropping the control plane rule, he checks app versions and credentials: devices on an earlier version, or devices that use an Amazon Bedrock API key, still need `bedrock.<region>.amazonaws.com`. AWS sign-in hosts are a separate matter.